**I think the research-agent PDF skill has a script that catches overlapping boxes before a non-fillable form gets filled in. Is that correct?**

Yes. Step 3 of the non-fillable workflow in FORMS.md (research-agent demo, anthropics/claude-agent-sdk-demos) begins with an automated check, run from the directory containing FORMS.md:

```
python scripts/check_bounding_boxes.py <JSON file>
```

The JSON file is `fields.json`, which lists the label and entry bounding boxes for each field. The script verifies that none of the boxes intersect and that the entry boxes are tall enough. When it reports errors, FORMS.md says to reanalyze the relevant fields, adjust the bounding boxes and iterate until no errors remain.